**Both creating and editing an Anthropic organization webhook seem to use POST. How does the API know which one I mean?**

The path decides. In the Admin API, where organization webhooks are in beta on the Claude API, a `POST` without an endpoint ID creates, and a `POST` with one updates:

```
POST   /v1/organizations/webhooks                        create
POST   /v1/organizations/webhooks/{webhook_endpoint_id}  update
GET    /v1/organizations/webhooks/{webhook_endpoint_id}  read one
DELETE /v1/organizations/webhooks/{webhook_endpoint_id}  remove
```

An update can change five fields: `url`, `name`, `description`, `enabled_events`, and `state`. The ID is the endpoint's `id`, which Anthropic sets and which starts with `wep_`. All of these requests need the `anthropic-beta: webhooks-2026-10-07` header, and an Admin API key can make every one of them.